Writing a mock for automated tests, a QA engineer needs to imitate the first exchange of a pizza-ordering assistant. It runs on Claude Haiku 4.5 with thinking enabled and a tool that checks delivery zones. Her draft mock returns one sentence of text and nothing else.

The opening turn of a Claude API conversation that combines thinking with tool use has more parts. Two components go in: the tools configuration and the user message. Three come out, in this order: thinking (Claude's reasoning), a text response, and a tool use request asking the application to run the zone check.

Her mock should contain all three, and her test should confirm that the application keeps them, since every first-turn block returns as input alongside the `tool_result`. All five components count toward the context window, and the three output components are billed as output tokens.